Ines runs a small online ceramics shop and already uses Claude to draft product descriptions. She would like to see how her pages rank in Google search, how many clicks they get and whether Google has indexed them, and she would like to do this inside Claude.

Google Search Console by Markifact is a plugin in the Claude marketplace that fits this need. It is made by Markifact, and its stated purpose is to track rankings, clicks and indexing in Claude, which are the three things Ines wants to follow. The marketplace lists it under three categories: Marketing, APIs and Websites. To get it, Ines opens the plugin's listing at https://claude.com/marketplace/plugins/google-search-console-by-markifact and selects "Add to Claude", which opens in a new tab.